**Getting an answer from another project without leaving the one you're in**

Write a request such as "Send this stack trace to my Mobile app project and ask for a fix" in a Claude Code project's conversation, giving both the content and the target project's name. Any reply from Claude in that other project shows up in the same conversation where you made the request. This is the feature called messages between projects, part of the Projects public beta. It's offered on Pro, Max, and Ultra, and on Team and Enterprise once an Owner turns on **Messages between projects**.